Okay, so Mercado Libre's finance team used Claude Cowork first. Where did it go from there, and do people actually keep using it?

From finance, Claude Cowork spread to Mercado Libre's marketing, HR, legal and compliance teams and to its business and commercial teams. Anthropic's case study counts more than 26,500 people across these teams, with 78% of them active every week. Some procurement teams went further and built their own Claude-powered agents to field questions from suppliers, and they did so without involving IT.